**Keeping Claude requests inside the US or EU on Agent Platform**

Data residency across the whole United States or European Union, with better availability than one region offers, calls for a multi-region endpoint on Claude Models on Google Cloud (Google managed). Such an endpoint may route a request to any region inside the chosen geography. For the European Union, pass `"eu"` as the SDK client's region or use `aiplatform.eu.rep.googleapis.com` as the cURL host. The United States equivalents are `"us"` and `aiplatform.us.rep.googleapis.com`.